# Two Makefile Values Compared: Session Duration and Region

The Makefile in anthropics/riv2025-long-horizon-coding-agent-demo, an archived demo of a coding agent running on AWS Bedrock AgentCore, was involved in two runtime problems described in its LEARNINGS.md. In one the Makefile's own default was too low, and in the other a shell variable displaced the default.

| | `SESSION_DURATION_HOURS` | `AWS_REGION` |
|---|---|---|
| Origin of the bad value | Makefile default `?= 1.0` | Wrong region exported in the shell |
| What it overrode | The Python code's `7.0` default | The Makefile's `?=` default |
| Effect | Agent had only 1 hour | Sessions silently never started |

**Duration.** One hour falls short of the 2–6 hours that the document gives for a typical full-stack build. The Python code already falls back to `7.0` when the env var is absent, so the fix is one line:

```makefile
SESSION_DURATION_HOURS ?= 7.0
```

**Region.** Running `make update-runtime-env` with the wrong region exported baked it into the runtime's environment. All secrets were in the target region, so Secrets Manager lookups broke and `get_github_token()` returned `None`. The handler immediately yielded an error and returned. No GitHub comment appeared, nothing was written to SSM, and CloudWatch had no logs because OTEL had not run long enough to export, which made the failure invisible on every observability channel.

The immediate remedy is to name the region, or to run `unset AWS_REGION` beforehand:

```bash
make update-runtime-env AWS_REGION=<REGION>
```

A root fix is still needed. The runtime env var block should use the non-exported internal variable `CF_REGION` rather than `$(AWS_REGION)`, isolating the runtime's region from the shell:

```makefile
"AWS_REGION": "$(CF_REGION)"
```